**I pushed a plugin fix yesterday and figured Claude would pick it up in its nightly sync. It still hasn't. How long do I wait?**

Waiting won't help, because there is no nightly sync. A plugin marketplace in a Claude Team or Enterprise organization never syncs on a schedule. Two things trigger a sync:

1. Someone selects **Re-sync** on the marketplace's page in **Organization settings**. The button may read **Check for updates** instead, and the same action appears in the marketplace's row menu on the **Marketplaces** tab or page.
2. Someone pushes to the repository's default branch while **Sync automatically** is turned on, which needs a webhook on the repository.

To get yesterday's fix now, open **Marketplaces**, select your marketplace, and choose **Re-sync**.